Sellers who need to add, bulk upload or import photos to Etsy listings are the audience for one skill in the Bulk Photo & Video Upload for Etsy plugin for Claude. Working from a folder or a set of links, it first pairs every file with its listing and then uploads the product photos, whether to a single listing or to many. Its name is bulk-upload-photos.